**QuickBooks profit and loss and payroll readiness tools**

`profit_loss_quickbooks_account` is an Intuit QuickBooks tool whose `totalExpenses`, `grossProfit` and `grossProfitMargin` fields report 0 / 100%, according to the connector notes in Anthropic's small-business plugin. The real figures are in the rows and in `monthlyBreakdown`. Another tool, `qbo_payroll_get_company_payroll_readiness`, can give this answer while `qbo_payroll_get_employees` returns a `total_count` for the same company:

```
has_employees: false
```

The plugin tells Claude to read both results, report both, and stage nothing while readiness says not ready.